While moving a nightly job into a new scheduler, an operations engineer has to re-enter the request headers by hand and is unsure which ones to carry over. The job pulls the company's Claude token consumption from `GET /v1/organizations/analytics/usage_report`, the Claude API's legacy usage report for organizations on a Claude Enterprise plan.

A working request authenticates by sending the API key as a bearer token and can also send a version header:

```bash
-H "Authorization: Bearer $ANTHROPIC_API_KEY"
-H 'anthropic-version: 2026-10-21'
```

The `Authorization` header carries the key, read here from the `ANTHROPIC_API_KEY` environment variable, and that key must have the `read:analytics` scope. The `anthropic-version` header is optional on this endpoint. For a brand-new integration she would call `GET /v1/organizations/analytics/usage` rather than this legacy report.